The ownership sentence is a single line of prompt text that tells Claude Fable 5.2 the code belongs to it:

```text
You are the owner and long-term maintainer of this codebase, and its design is up to you.
```

Add it when you want the model to improve the structure as it works. It makes the model much more likely to consolidate duplicated code into one shared function. On Anthropic's small coding tasks, consolidation happened in about 75 percent of runs with the sentence and in under 10 percent without it.